**Code review: is `session_id=work.id` correct?**

*A teammate's Python pull request for our Claude Managed Agents self-hosted webhook worker (beta) sets both `work_id` and `session_id` to `work.id`, and calls `handle_item()` on the poller. Looks odd to me.*

Both points need fixing. Every item that `client.beta.environments.work.poller()` yields feeds three separate arguments: `work_id` takes `work.id`, `session_id` takes `work.data.id`, and `work_secret` takes `work.secret`. The method belongs to the worker object, which you get with the working directory set:

```python
await client.beta.environments.work.worker(workdir="/workspace").handle_item(
    work_id=work.id,
    environment_id=environment_id,
    session_id=work.data.id,
    environment_key=environment_key,
    work_secret=work.secret,
)
```

The other two arguments, `environment_id` and `environment_key`, come from the host's environment variables, not from the work item. Check that `work_secret` is present as well, since mounting the session's memory stores depends on it.